**Ranked causes and measured fixes for lost reasoning**

A ranked list of causes and a measured outcome for each fix are useful to anyone whose Claude API harness keeps invalidating `thinking` blocks on a preserved-thinking model, for example Opus 5.5 or Claude Haiku 5.5. One workflow reports both, together with a break profile. Before touching anything it establishes the scope, the quality bar and a baseline, and at the end it hands over the changes plus the break profile. The command is `/claude-api preserved-thinking-migration`.